**I heard Wonda's quality scores went up during testing and that Wondr's coaches liked its tone. Is that accurate?**

It is, as Anthropic's Wondr Health case study reports it. Wonda, Wondr Health's Claude-powered AI coach, went through two rounds of scored human evaluation, and its scored response quality improved between them. Wondr's coaching and clinical teams gave it a strong reception on three qualities: tone, empathy, and personalization. The case study describes those teams as the two groups who most needed to trust Wonda. These findings come from internal evaluation in the project's first phase, before Wonda was put in front of real participants.